**Can I drop `grep` from the agent toolset and add a tool of my own?**

Yes. In the Anthropic TypeScript SDK, `betaAgentToolset20260401(ctx)` returns a plain array of tools (`bash`, `read`, `write`, `edit`, `glob`, `grep`) for the session context `ctx`, so ordinary array operations customize it. Filter to remove a tool, and spread to add any `BetaRunnableTool`, shown here as `myCustomTool`:

```ts
const withoutGrep = betaAgentToolset20260401(ctx).filter((t) => t.name !== 'grep');
const extended = [...betaAgentToolset20260401(ctx), myCustomTool];
```

The Node-only module `@anthropic-ai/sdk/tools/agent-toolset/node` also exports the individual factories: `betaBashTool`, `betaReadTool`, `betaWriteTool`, `betaEditTool`, `betaGlobTool` and `betaGrepTool`. The toolset executes shell and file operations directly on the host, so keep it inside a container or other isolation boundary you control.